An endpoint engineer pushes all laptop settings through device management and has been asked to get the company brand into Claude's designs and slides. For Claude Desktop on third-party (3P) configured by MDM or a bootstrap server, two keys set organization design systems, which are brand folders shared as plugins. `allowedPluginMarketplaces` names the marketplace, and `artifactsDesignSystemPlugins` names the plugins that count as design systems.

```json
{
  "allowedPluginMarketplaces": [
    {
      "source": "github",
      "repo": "acme/brands",
      "ref": "3f9c1a7be04d52816f0c9d3e8a7b64125de0f983",
      "credentialKind": "userGit"
    }
  ],
  "artifactsDesignSystemPlugins": [
    "acme-design-system@acme-brands"
  ]
}
```

`ref` holds a full 40-character commit, never a branch or tag, and each plugin is written as `plugin@marketplace`. Because this engineer uses an MDM profile, he has to write each of the two lists as a string.